# Decision guide for folding a subagent

Folding, in Anthropic's single-agent-loop-kit, means turning a subagent into a skill and tools inside the main agent. These are the kit's answers at several decision points.

**A chain or break the change touches has no eval task.** Stop and say so. The breaks come from the "Break map" in `PLAN.md`, which is read before the fold. A chain must get its task before the change goes ahead, while a break-map gap is the person's call. The kit holds that a change scored on an eval blind to its chains has not been measured.

**This is the first fold.** The router becomes the main agent and may now answer users and call tools. Delete its "never answer, always delegate" rules within the same change, covered by the same eval run.

**Sorting the prompt left nothing for a skill body.** Write no skill. Ending up with tools alone is common for a thin subagent, and the kit counts it a good result.

**The new skill's description resembles an existing one.** Rewrite it. The kit warns that similar-sounding skills will be picked at random, and the description is the only part the agent sees before choosing to load a skill. Keep it to a sentence or two, in a user's words, saying what it covers and when to load it.

**The subagent always called three endpoints in a row.** Make them one tool, since tools are grouped by what the user wants rather than by API.

**Another subagent already wraps the same API.** Reuse it; the main agent needs it once.

**Raw data or a summary?** Return raw results, so the main agent sees the data rather than another model's summary of it.